**Q: Just curious: which endpoint does the alerts tool in the C# MCP weather example hit? And will a lowercase state like "ca" be sent as is?**

`GetAlerts`, a tool in the C# Model Context Protocol (MCP) quickstart server, queries the National Weather Service API path `/alerts/active/area/{state}`. The US state code isn't passed through unchanged, because the method uppercases it with `state.ToUpperInvariant()` while building the path:

```csharp
using var jsonDocument = await client.ReadJsonDocumentAsync($"/alerts/active/area/{state.ToUpperInvariant()}");
```

An input of `ca` therefore produces `/alerts/active/area/CA`. Here `client` is an `HttpClient` whose `BaseAddress` is `https://api.weather.gov`, and `ReadJsonDocumentAsync` is the quickstart's own extension method, which fetches a URI and parses the response into a `JsonDocument`.